**Where a government sends Anthropic a request to remove content**

The path for a content removal request to Anthropic depends on who is making it. If the submission is governmental, it is emailed to a dedicated address that Anthropic reserves for government authorities and regulators, known as the Designated Point of Contact for Authorities and Regulators. A user with a removal request takes another path and uses the mechanisms that Anthropic provides under Illegal Content Reporting.